Keyboard shortcuts or tab-based navigation can be more reliable than a click when a computer use agent must operate a tiny checkbox or a system tray icon. Developers who control the automated interface can also enlarge the targets by zooming the browser, adjusting UI scaling or lowering the system DPI, and even a modest enlargement improves reliability disproportionately. Both pieces of advice, for Claude Opus 4.7 and the Claude 4.6 family, come from Anthropic's computer and browser use best-practices guide of May 13, 2026.